A startup founder has the sandbox software installed and now needs the agent and its work queue to exist on Anthropic's side, ideally after previewing what will be made.

Step 3 of the OpenShell quickstart for Claude Managed Agents uses two `ant` CLI commands:

```sh
ant apply --dry-run .    # shows the plan
ant apply --yes .        # creates both, writes claude-lock.json
```

The first shows the plan. The second creates the agent, defined in `./agents/openshell-demo.md`, and the self-hosted environment, defined in `./environments/self-hosted.yaml`, then writes `claude-lock.json`. Healthy output lists both files as `created`. On a later run it says `Everything is up to date`.

Both commands must be run from the quickstart's own directory, `managed-agents/self-hosted-sandboxes/openshell`, and never from the parent, because `ant apply` walks the directory it is given.